An unauthorized response stopped Marek, a DevOps contractor, while he tested a client's proxy for Claude Code, and he nearly replaced every secret at once. The proxy is an LLM gateway, which forwards requests to a model provider, so a `401` can come from either side.

A `401` from the provider means that the gateway's provider credential is wrong or expired. A `401` from the gateway means that Marek should check the key he sent. If the gateway reads the `x-api-key` header, he sends the key there instead of in `Authorization: Bearer`:

```bash
curl -sS -w '\n%{http_code}\n' -X POST "https://llm-gateway.example.com/v1/messages" \
  -H "x-api-key: <gateway-key>" \
  -H "anthropic-version: 2023-06-01" \
  -H "content-type: application/json" \
  -d '{"model": "claude-sonnet-4-6", "max_tokens": 1, "messages": [{"role": "user", "content": "."}]}'
```

Here `<gateway-key>` is an administrative, test, or developer key that the gateway accepts.